A studio making a crime-fiction writing tool on the Claude API finds thirty zeros in its test results. Some come from weak scenes, and others come from requests that were declined. One engineer proposes moving the declined cases into the error log next to the timeouts.

An eval should handle them differently. A refusal is a graded outcome, not an error, so it does not belong among attempts that failed for infrastructure reasons. It should be recorded as its own metric.

The purpose is to keep two kinds of zero from being summed. A refusal-zero means the request was declined, while a capability-zero means the attempted answer fell short. When the studio reports refusals separately, its results show how many of the thirty zeros are of each kind, where a combined total would blur them together.